Kick, which has a plugin in the Claude marketplace on claude.com, is introduced on its listing page as "the accounting ledger that helps you scale your judgment." That wording is the listing's own description of the product. The same page goes on to name the accounting work that a connection to Kick supports, including categorizing transactions and reconciling books.